**Q: Does any ruleset count as branch protection for Code Review, or are specific rules needed?**

Specific rules are needed. Claude Code's Code Review uses branch protection to decide which copy of `REVIEW.md`, the review instruction file, it reads. A ruleset counts only if it turns on one of these:

* **Restrict updates**
* **Require a pull request before merging**, with at least one required approval

The pull request rule has an extra condition on branches other than the default: the ruleset must also dismiss approvals on a new push or require approval of the last push. A pull request rule with zero required approvals doesn't qualify on any branch.

The default branch can use a classic branch protection rule instead, but other branches count as protected only through a ruleset.